**Editing YAML just to rotate a token feels clumsy. Why not pass `--token-version` on the command line when I run setup?**

Persistence is the reason. In a Docker Compose deployment of MCP tunnels for Claude Platform (research preview) with programmatic access, `--token-version` belongs in the `setup` service's command in `docker-compose.yaml`, so that the new number is still in place for later runs of the setup component. The number also has to move: the setup binary refuses to rotate the tunnel token when the value hasn't changed. For each rotation, increment the integer in the file, for example from `--token-version=1` to `--token-version=2`, set your Workload Identity Federation variables, and only then run:

```bash
docker compose run --rm setup
```